An instructor at a coding bootcamp prepares lessons around Claude Code and would rather not be on the newest build while a course is running. He asks a teaching assistant whether Claude Code offers a steadier line of updates.

It does, through `autoUpdatesChannel`. This setting lets Claude Code follow the stable release channel instead of latest.

The key has the scope `Any file`, so the instructor has four possible places for it. `~/.claude/settings.json` is the user file, `.claude/settings.json` is the project file, `.claude/settings.local.json` is the local file, and managed settings are what an organization deploys. He can set `autoUpdatesChannel` in his own user file, and the bootcamp could include it in managed settings.